**We enabled Access Transparency this morning and have no events yet. Shouldn't the log be there, just empty?**

*I expected a checkpoint with size zero, but I can't fetch anything.*

There is no empty log to fetch. Enabling Access Transparency, which is offered to eligible customers, does not create the transparency log on the spot. Anthropic creates it when the first Access Transparency event is recorded for your organization after enablement. Before that moment, every transparency log endpoint in the Compliance API returns `404`, so what you are seeing is the expected state. Once the log exists, each `anthropic_access` or `cmek_preserve` event recorded for your organization is appended to it. The transparency log is in beta, and its endpoints and response shapes can change.